Step 3, creating user profiles, is repeated for each end customer (a vendor's customer) applying to Anthropic for zero data retention (ZDR) on Claude Platform. The profile's `access_type` is set to `application`, which is the default. The name differs by language and tool:

| Language or tool | Name |
|---|---|
| Java, PHP | `accessType` |
| C#, Go | `AccessType` |
| CLI | `--access-type` |

Once the profile exists, the vendor attributes every request for that customer with the user profile's ID.